**How to run `expansion-kickoff` in the employment-legal plugin**

The `expansion-kickoff` skill belongs to the `employment-legal` plugin in Anthropic's claude-for-legal GitHub repository. These steps show how to start it and what its instructions direct Claude to do.

**1. Invoke the command.** Pass a country name as the argument:

```
/employment-legal:expansion-kickoff Germany
```

Leaving the argument off also works, and the skill will ask which country you mean:

```
/employment-legal:expansion-kickoff
```

**2. Let Claude load its context.** Two things are loaded in order. The first is `~/.claude/plugins/config/claude-for-legal/employment-legal/CLAUDE.md`, the plugin's configuration file, which supplies the jurisdictional footprint and the escalation table. The second is the `international-expansion` reference skill, whose full workflow Claude then runs.

**3. Answer the duplicate check if it appears.** Each country has its own tracker, a YAML file that persists after the session. When one is already present for the country, Claude is told to flag it with this message:

> "An expansion tracker for [country] already exists. Use `/employment-legal:expansion-update [country]` to update it, or confirm you want to start over."

You can switch to the update command or confirm the restart.

**4. Find the tracker.** On completion Claude creates the file at this path:

```
~/.claude/plugins/config/claude-for-legal/employment-legal/expansion-[slug].yaml
```

The tracker sits in the same directory as the `CLAUDE.md` configuration file. As the plugin's README states for every output, what the kickoff produces is a draft for attorney review.